**Review comments on a draft key-management runbook**

The draft under review covers a Claude Enterprise deployment that will use customer-managed encryption keys (CMEK). Under CMEK, Anthropic encrypts certain data at rest with a key that the customer creates in its own cloud key service. Four lines of the draft drew comments.

**Draft line:** "If we pick the wrong key, detach it and attach the correct one."

*Comment:* Strike this step. After a key is attached, there is no removing it and no swapping in a replacement. Add a second-person check of the key before the attach step instead.

**Draft line:** "After attachment, everything we have stored so far is protected by our key."

*Comment:* This overstates the coverage. The key protects only data written after it takes effect, so earlier data falls outside it. Reword the line and record when the key took effect.

**Draft line:** "Delete unused-looking keys during quarterly cleanup."

*Comment:* Exempt the CMEK key by name. Should it be deleted, Anthropic can't recover the data it protects. Disabling also has consequences: within about an hour, Anthropic loses the ability to decrypt that data. Both actions deserve their own approval step.

**Draft line:** "Anthropic handles key rotation and usage audits."

*Comment:* Reassign these tasks to our team. The key remains under our control, which is what lets us rotate it, audit how it is used, and remove Anthropic's access. Keep rotation separate from replacement in the wording, since the first is available to us and the second is not.